**What counts as "overengineering" with Claude, and which models should I watch for it?**

Watch Claude Opus 4.5 and Claude Opus 4.6. Both tend to overengineer, and it shows up in three ways: extra files, abstractions that the task doesn't need, and flexibility that nobody requested. If you see this and don't want it, add specific guidance that keeps solutions minimal. Anthropic's sample prompt opens like this:

```text
Avoid over-engineering. Only make changes that are directly requested or clearly
necessary. Keep solutions simple and focused:
```

Four rules follow. Scope limits changes to what was asked. Documentation keeps comments and annotations off unchanged code. Defensive coding skips handling for impossible scenarios. Abstractions rules out helpers for one-time operations and design for hypothetical needs.